In mid-August, a freelance photographer on a calendar year needs to know how much he has cleared so far, so he can work out his estimated US federal tax. His books are in Xero. The tax-season-organizer skill in Anthropic's small-business plugin handles this in its quarterly mode. It tells Claude to call the Xero tool `get_profit_and_loss` for January 1 through the last day of the most recently completed quarter, which for him is June 30. Claude captures three figures: total income, total expenses and net profit. These are the same three figures the skill takes from QuickBooks, so either ledger feeds the estimate. The skill's Connector Query Guide attaches a warning to the Xero quarterly tools: each tool name should be confirmed before the first live run.